Family-history societies rent a genealogy assistant that reads old parish records and suggests leads. It runs on Claude in Microsoft Foundry, on a deployment hosted on Anthropic. The developer wants each society registered so that its requests can be told apart, and she searches the Foundry resource for somewhere to register them.

User profiles do this job: a profile stands for one end customer, and requests that carry its ID are attributed to that customer. She won't find the registration call on Foundry, because the `/v1/user_profiles` endpoints are not available there. The profiles are created in an organization on the Claude API. That organization's credentials only manage the profiles, and requests to Claude still use her Microsoft Foundry credentials. The Foundry resource's organization also has to be linked before IDs are sent. For a deployment hosted on Azure, she would contact her Anthropic account team first.